**Can I make the Anthropic C# SDK check that a Claude API response is fully well-typed right away, rather than finding out when I read a field?**

There are three ways, differing in scope. By default the SDK throws `AnthropicInvalidDataException` only when you access a mismatched property. To check one response you already hold, call `Validate()`:

```csharp
var message = await client.Messages.Create(parameters);
message.Validate();
```

To turn on upfront checking for a whole client, set `ResponseValidation`:

```csharp
AnthropicClient client = new() { ResponseValidation = true };
```

For a single method call, set the same option through `WithOptions`:

```csharp
var message = await client
    .WithOptions(options =>
        options with { ResponseValidation = true }
    )
    .Messages.Create(parameters);
```

In these examples `parameters` is a `MessageCreateParams` instance.